A recipe-sharing forum built in PHP needs Claude to suggest tags for new posts. The company's cloud team sent the developer one token string for Amazon Bedrock, while her draft code expects an access key ID and a secret key.

That string is a bearer token, an alternative to AWS credentials on the `bedrock-runtime` endpoint. In Anthropic's PHP SDK, `Bedrock\Client::withApiKey` takes the token first and the region second. Requests then go through `$client->messages->create(...)`.

```php
<?php

use Anthropic\Bedrock;

$client = Bedrock\Client::withApiKey('your-bearer-token', 'us-west-2');

$message = $client->messages->create(
    maxTokens: 1024,
    messages: [
        ['role' => 'user', 'content' => 'Suggest tags for a lentil soup post.']
    ],
    model: 'us.anthropic.claude-opus-4-6-v1',
);
echo $message->content[0]->text;
```

Claude Opus 4.6, like other models numbered 4.6 or lower, doesn't support API version `2026-10-21` on Bedrock. The latest SDK sends it by default, which can cause a 400 error, so pin the last major version before it.